**Pull request: enable prompt caching in the trip-planner chat (Python, Claude Opus 5.6)**

*Summary.* This change adds one argument to the Messages API call so that repeated prompt content is read from a cache instead of being processed again.

```python
client = anthropic.Anthropic()

response = client.messages.create(
    model="claude-opus-5-6",
    max_tokens=1024,
    cache_control={"type": "ephemeral"},  # added
    system="You help travelers plan rail itineraries.",
    messages=[{"role": "user", "content": "Plan three days from Lyon to Turin."}],
)
print(response.usage.model_dump_json())
```

*Why automatic caching.* Travelers refine their plans over many turns, so `messages` keeps growing. With `cache_control` at the top level, the system places the cache breakpoint, the end of the cached prefix, on the last cacheable block. It caches all content up to and including that block and moves the breakpoint forward as the conversation lengthens.

*What gets cached.* The cache covers the full prefix in the order `tools`, `system`, `messages`, ending with the block that carries the breakpoint. This call defines no tools today. Any added later would sit at the front of the prefix, ahead of the system prompt.

*How to check.* The `print` line outputs the usage of each response as JSON for reviewers to inspect.

*Portability.* The service calls the Claude API, where prompt caching is stable. The feature has the same stable status on Microsoft Foundry, Claude Platform on AWS, Amazon Bedrock, Amazon Bedrock (bedrock-runtime), and both forms of Claude Models on Google Cloud, Anthropic managed and Google managed.